**An embedded UI that can kick off actions makes me nervous. Who is accountable for the security design of MCP Apps?**

The security model is in the scope of the MCP Apps Working Group, the body that maintains the official Model Context Protocol extension for interactive user interfaces. It has five parts: the threat model, sandboxing, security policy, permissions, and the auditability of UI-initiated actions. That last item speaks directly to your worry about actions that start from an app's interface. A second body, the Security IG, is a related group, and its overlap with MCP Apps is sandboxing, permissions, and review of UI-initiated actions. Keep in mind that each individual app built on the extension is still the responsibility of its author.